`claude plugin validate` is the Claude Code shell command that checks a plugin marketplace, which is a directory with a `.claude-plugin/marketplace.json` file listing plugins and where to fetch each one. Run it after every edit while you add plugins:

```bash
claude plugin validate ./my-marketplace
```

The command is one of two tests. Before you share the marketplace, also install from it on your own machine, because validation and installation catch different problems.